**How to explain in your own UI why fast mode is off (TypeScript Agent SDK)**

An app built on the TypeScript Agent SDK doesn't need to work out fast mode availability itself. With Claude Code v2.1.219 or later, `fast_mode_disabled_reason` names the check that blocked fast mode.

1. **Opt the session in.** Pass `fastMode: true` in the `settings` option, or pass it through `applyFlagSettings()`. A session that hasn't opted in is what the code `sdk_opt_in_required` describes.
2. **Choose where to read the field.** It appears on `SDKResultMessage`. Together with `fast_mode_state`, it also appears on `SDKSystemMessage` and `SDKControlInitializeResponse`, which lets you show the state before the first turn.
3. **Map each code to a sentence**, as the code below does.
4. **Word the no-reason case carefully.** The field is absent when nothing blocks fast mode, but a request may still run at standard speed. It is also absent during a rate-limit cooldown, when `fast_mode_state` is `"cooldown"`.

```typescript
import { query } from "@anthropic-ai/claude-agent-sdk";

const explanations: Record<string, string> = {
  free: "The account lacks the paid subscription or usage credits required.",
  preference: "Your organization has disabled fast mode.",
  extra_usage_disabled: "Usage credits are turned off for the account.",
  model_not_allowed:
    "The fast mode model isn't in the organization's availableModels allowlist, or the provider refused fast mode for this session's model.",
  network_error: "The availability check couldn't reach api.anthropic.com.",
  unknown: "Claude Code couldn't determine availability.",
  pending: "The availability check hasn't completed yet.",
  not_first_party: "This session's provider doesn't offer fast mode.",
  disabled_by_env:
    "CLAUDE_CODE_DISABLE_FAST_MODE is set, or the model's region on Google Cloud's Agent Platform doesn't offer fast mode.",
  sdk_opt_in_required: "The session hasn't opted in to fast mode.",
};

for await (const message of query({
  prompt: "Hello",
  options: { settings: { fastMode: true } },
})) {
  if (message.type === "result" && message.fast_mode_disabled_reason) {
    console.log(explanations[message.fast_mode_disabled_reason]);
  }
}
```